**Q: Can we give different teams different models in Claude Code, and is it just a client setting people could change?**

With Claude apps gateway you can, and model access isn't left to the client. Groups from your identity provider (IdP) map to three things in the gateway: model allowlists, managed settings policies, and upstreams, meaning the providers that serve inference. The gateway enforces the model allowlist on the server side.

Managed settings work in two steps. The gateway picks the policy that belongs to the developer's group, and the Claude Code CLI then applies it at the managed settings tier. So one IdP group can have a different model list, policy, and upstream than another.